**I manage several workspaces in the Claude Console. Are the personal and service account keys always locked to a single workspace, so that I'd need one for each?**

They aren't always locked to one. Personal keys, which act as you, and service account keys, which act as a service account, offer two kinds of reach in the Claude Console. A key can be scoped to one workspace. Alternatively, it can work on admin endpoints and across every workspace that the account can reach. The wider option is still bounded by the account behind the key: for a personal key that means the workspaces you can reach, and for a service account key it means those the service account can reach.